**Channel instructions in Claude Tag**

**Channel instructions** is a field on the Configure page for a Slack channel in Claude Tag. It holds standing guidance, and Claude reads it in every new session in that channel. Suitable content includes what the channel is for, the conventions it follows, the tone replies should take, and anything Claude should do or avoid there. Channel members can write it unless an admin has restricted editing.